**Who does what when making assets on Canva Pro or Teams**

On Canva's Pro or Teams tier, the design work in Anthropic's small-business plugin example is split between Claude and the business owner. Claude's part is to list matching templates from the owner's library, ask for a choice, create design shells with links, and later export PNG previews for approval. The owner's part falls in between: adding the product photos and text inside Canva, then coming back with the design IDs. This handoff is Stage 2, Canva asset generation, in the canva-creator skill's worked example.